Valid AWS credentials are in place, yet a Ruby app that writes wedding-planning checklists with Claude raises an error about a missing region. Its developer assumed the client would fall back to some standard location.

The beta client for Claude Platform on AWS, `Anthropic::AWSClient` in Ruby, has no default region. It needs a region for two jobs: signing requests with SigV4, the AWS request-signing method, and building the base URL. If it needs one and cannot find it, it fails with an error, and the same holds in every SDK language. A workspace is bound to a single AWS region, so the app should pass that value as `aws_region` or export it:

```bash
export AWS_REGION='us-west-2'
```

One setup needs no region at all: authenticating with an API key while also supplying a base URL in the `ANTHROPIC_AWS_BASE_URL` environment variable.